**Q: Strange one: our old script still invites people to our Claude Console organization using an API key. I read that keys are blocked from doing that. Why does it work?**

The likely reason is that **Allow API keys to perform sensitive actions** is on for your organization. Inviting someone through the Admin API is a sensitive action, which API keys can't perform by default, and that setting is the exception. In some organizations Anthropic turned it on to keep existing scripts working, so it can be on without any of your admins having touched it.

Look at the Security page in the Claude Console (platform.claude.com/settings/security) to see its state. A leaked key can perform these actions too while it's on, so turn it off once nothing depends on it.